How Anthropic's app got its permission matters when you link a Microsoft Azure subscription in the Verification Portal for Claude Platform. A Reader role handed out some other way, for instance through the Azure portal, is something to check once “Couldn’t verify access” persists and the causes shown under it don't fit. The repair has two parts in order: delete that role assignment, then get an owner of the subscription to repeat the second of the Verification Portal's two commands.